**We'd like one shared config template for all our self-hosted Claude Managed Agents servers, with options for every provider filled in ahead of time. Unused ones just sit idle, right?**

They don't. Some settings carry a label such as "`bedrock` only", meaning that the setting works with that one provider and no other. Similar labels tie settings to a specific store or a specific secret manager.

If a server has such a setting while it uses a different provider, store, or secret manager, it doesn't start. A template with a `bedrock` only option filled in would therefore stop every server that uses another provider.

Build each server's configuration from the settings that match what that server uses, and leave out labeled settings that belong to the alternatives.